A status page at Yuki's newsroom labels a column "last successful update" for each Git-connected Plugin collection. One row shows a recent time next to a failure, and a brand-new collection shows a time although it has never synchronized.

The column displays `last_sync_ended_at` from List Plugin Marketplaces (`GET /v1/organizations/plugin_marketplaces`), and the label is wrong. This RFC 3339 field records when the most recent synchronization attempt to finish did so, whatever its outcome. For a repository marketplace on which no synchronization has run yet, it holds the time the marketplace was created. It is null for a marketplace that is not synchronized from a repository.

Yuki should relabel the column and show `sync_status`, the most recent synchronization's outcome, next to it. The Plugins API that provides both fields is limited to Claude Enterprise organizations without HIPAA readiness enabled.